A podcast network's engineer keeps a checklist of everything that Claude can do on Amazon Bedrock, with most rows ticked. She plans to switch the show-notes writer to Claude Mythos 5.2 and treats that checklist as proof that nothing will break.

The checklist doesn't answer the question for this model. Amazon Bedrock serves Claude Mythos 5.2 and Claude Fable 5.2 on one endpoint only, `bedrock-runtime`. A feature marked as available on Bedrock in general may therefore be missing for them.

She should look at Anthropic's documentation page for the `bedrock-runtime` endpoint, which lists what that endpoint lacks, and compare it with the features that the show-notes writer uses. Automatic prompt caching is an exception to relying on that page: on `bedrock-runtime`, a top-level `cache_control` returns a 400 error, and explicit breakpoints are needed.